**Q: I'm tidying up the egress policy on our running Claude Enterprise MCP tunnel (Helm). A teammate says to clear out `networkPolicy.egress.mcpServers` now that traffic goes via the forward proxy. Is that correct?**

No, clearing it goes too far. The one thing to take out of `networkPolicy.egress.mcpServers` is the forward proxy's entry, which was a temporary addition. Every other entry there stays as it is.

The removal belongs to a single change: first give `networkPolicy.egress.anthropic` in `values.yaml` the forward proxy's IP ranges and port, then delete the temporary entry, then apply the change to the stack. Because this ends the pods' direct route to Anthropic, confirm beforehand with the tunnel client's `doctor` command that each pod uses the forward proxy.